A single Claude API request can return a piece of feedback's category, confidence score, tags and sentiment together. With structured outputs, which constrains Claude's response to a schema sent with the request, a Python developer writes each value as a typed field on a Pydantic `BaseModel` subclass:

```python
from pydantic import BaseModel

class Classification(BaseModel):
    category: str
    confidence: float
    tags: list[str]
    sentiment: str
```

The score uses `float` and the tags use `list[str]`. This class, named `Classification`, is handed to the Python SDK's `client.messages.parse()` through `output_format`.